Temperature, the parameter that sets the randomness of a language model's predictions, shapes output in two directions. Higher values give more creative and diverse text, with multiple variations in phrasing and, in fiction, variation in the answers too. Lower values give more conservative and deterministic text that keeps to the most probable phrasing and answers. The concept is not unique to Claude.